`null` in the `role_ids` field of a Claude Enterprise group marks a degraded read from the Admin API. That field normally lists the IDs of the custom roles attached to the group, and it comes back as `null` when role data was temporarily unavailable. The correct response is to retry the request. A group that truly has no roles is represented differently, by the empty list `[]`.